**One allowlist change, two symptoms**

Two failures can appear together for one agent in Claude Managed Agents: its live sessions refuse to take another turn, and attempts to create new sessions from it no longer succeed. If the agent is pinned to a geography, for example with `"inference_geo": "us"` in its `model` object, a workspace setting may have changed. The pin is validated at session creation and on each turn, so both symptoms follow once the value is dropped from the workspace's `allowed_inference_geos`.